A teachers' union representative drafting a workload survey needed to decide which tasks to ask about first. One starting point came from Brendan Kereiakes, Product Lead for Core, Growth & Teacher AI at ClassDojo, the education company that builds AI teaching assistants with Claude. In Anthropic's ClassDojo case study, Kereiakes described teachers as "overwhelmed and under-supported" and said ClassDojo examined where their time was going. The company identified three major time-consuming activities: lesson planning, developing behavior interventions, and writing communications both internally and to parents. He added that many teachers report spending half their time on paperwork instead of instruction, which leads to twelve-hour workdays and burnout. The representative used those three activities as survey categories and credited the observation to Kereiakes, since it reflects what teachers told ClassDojo.